Lotte Homeshopping is a major Korean home shopping operator whose product launches were being delayed, according to Anthropic's "The Enterprise AI Transformation Guide for Retail." Communication bottlenecks between quality assurance (QA) teams and product partners held up launch timelines. Time-consuming verification of test reports, documentation and regulatory compliance requirements, including KC certification for the Korean market, also slowed time-to-market.